**Choosing the principal for an agent's runs**

Runs of an agent in the beta Claude Managed Agents API have an execution principal, and by default that principal is `service_account`. The alternative is `aws_role`. This setting is the agent's execution identity. The two choices match the parameter types listed below, and the union that covers both is named `BetaManagedAgentsExecutionIdentityParams`.

```
aws_role          BetaManagedAgentsAWSRoleExecutionIdentityParams
service_account   BetaManagedAgentsServiceAccountExecutionIdentityParams
```